Machines check the traffic, and Anthropic's reviewers stay out of it: that is the arrangement for a Claude workspace whose Sealed Safety Data (encrypted prompts, responses and model reasoning) is written to storage the customer owns. At the automated safety monitoring step, content isn't shown to any person. Anthropic Human Review, the process that lets a specialized Anthropic team look at monitoring findings, is never on for such a workspace. The offering that works this way is Enterprise Frontier Safeguards (EFS), currently in beta.